**Messages Batches API: sandbox calls at regular prices**

The Messages Batches API, Claude's interface for batch requests, allows the code execution tool to be included. That tool lets Claude run Bash commands and create, view or edit files in a secure sandboxed container. A code execution tool call made through a batch carries the same price as one made in a regular Messages API request, so batching neither raises nor lowers what the call costs.